**`has stalled` in a Claude Code watch**

A message containing `has stalled` means that Claude has stopped checking your pull request. It concerns a watch, the ongoing work that Claude Code's `/ship` or `/steward` starts. If the session stays idle, the watch ends within an hour. When the message includes `Fix that first`, resolve the error shown above it. To restart the watch, type the command that the message gives, for example:

```
/steward 41
```